A token with the `org:admin` scope does some things in a Claude Console organization that a Console Admin API key does not. Only the token manages service accounts and federation. The token is also, by default, the only one of the two credentials that can perform sensitive actions, such as inviting members.